**Self-test with answers: beta stream fields and SDK helper names in the Claude Messages API**

1. *A request enables Resumable Messages, a beta feature. A tool use block ends with a `content_block_stop` event that has `incomplete: true`. Should your code parse the tool input?*
No. A block marked this way is not part of the final `content`. Leave its tool input unparsed, and if it is a thinking block, don't wait for its signature.

2. *Which header makes `input_transformations` appear, and where?*
The beta header `thinking-binding-controls-2026-08-01`. The array is carried by the `Message` object in `message_start`, the event that opens the stream.

3. *Under that header, a server-side fallback happens mid-stream. Where are the serving model's entries?*
They are in the final `message_delta` event, which carries the `input_transformations` array again.

4. *In the Anthropic Go SDK, which two names replace `client.Messages.New()` when you stream but want the whole `Message`?*
Start with `.NewStreaming()` and collect the events with `message.Accumulate()`.

5. *Which SDK uses `.Aggregate()`?*
The C# SDK. It pairs with `.CreateStreaming()` and gives the `Message` that `client.Messages.Create()` would return.

6. *Two SDKs build the complete `Message` with `MessageAccumulator`. Name them and their streaming calls.*
Java, which streams with `.createStreaming()`, and PHP, which streams with `->createStream()`.

7. *What are the non-streaming counterparts in those two SDKs?*
Java has `client.messages().create()`, and PHP has `$client->messages->create()`. The accumulated `Message` is identical to what those calls return.